**I'm writing my first SKILL.md for the Claude API and my description keeps growing. How long can it get, and could I skip it instead?**

You can't skip it, and it has a cap. In a custom Agent Skill, `description` is one of the two YAML frontmatter fields in `SKILL.md`, next to `name`. It must contain some text, it may run to 1,024 characters at most, and XML tags aren't permitted in it. A short valid example:

```yaml
---
name: financial-skill
description: Helps analyze financial data.
---
```

If your draft passes 1,024 characters or includes XML tags, edit it before uploading.